A marketing coordinator often has to ask the company's lawyers for help, for instance with a new sponsorship deal. Last week he filed the same request twice by mistake. He wants to know whether Claude can work with those requests: file one, look through them, open a particular one and remove the duplicate.

His company uses SpotDraft for contracts and for legal intake requests. The SpotDraft plugin for Claude lists four tools for legal intake:

```
create_legal_intake
delete_legal_intake
get_legal_intakes
get_legal_intake_by_id
```

The names match his four needs. One is named for creating an intake and one for deleting an intake. The two `get_` tools differ in scope by name: `get_legal_intakes` is plural, while `get_legal_intake_by_id` refers to a single intake and its ID. The plugin's Claude marketplace listing states that Claude can query legal intake requests and tasks.